A research nurse asks during protocol planning what would happen if several participants in the high-dose arm became seriously ill: would the whole trial pause, or only that arm? Section 9.4.6, Planned Interim Analyses, of the FDA clinical protocol template in Anthropic's anthropics/healthcare clinical-trial-protocol skill has the protocol answer that.

It asks for the safety findings that would prompt temporary suspension of enrollment and/or study intervention use until a safety review, either routine or ad hoc, is convened. It asks for details of the proposed halting rules, including whether they apply to the entire study, specific study arms, participant subgroups or other components. Its examples of findings that might trigger a review are the overall number of serious adverse events (SAEs), the number of occurrences of a particular type of SAE, severe adverse events or reactions, or an increased frequency of events.